**"Distribute Bulk Creates Across Users" (Zoom plugin)**

"Distribute Bulk Creates Across Users" is a best practice in the rate-limiting guide of the Zoom plugin in Anthropic's knowledge-work-plugins repository. It works around Zoom's limit of 100 meeting creates or updates per day per user by rotating through several host users, round-robin. A 100 ms pause between requests, through a `sleep` helper, prevents a per-second burst.

```javascript
// Avoid hitting the 100/day per-user limit
const hosts = ['host1@co.com', 'host2@co.com', 'host3@co.com'];
let hostIndex = 0;

for (const meeting of meetingsToCreate) {
  const host = hosts[hostIndex % hosts.length];
  await zoom.request('POST', `/users/${host}/meetings`, meeting);
  hostIndex++;
  await sleep(100); // Prevent per-second burst
}
```